The Song Generator plugin, made by MegaScenes and listed in the Claude marketplace, includes two components. The first is a connector named Song Generator Megascenes, which connects to megascenes.com. The second is a skill named vocal-accompaniment-megascenes, whose description tells Claude when to use it and what to do: mix a person's own voice recording with accompaniment audio through MegaScenes and return the file link.